The summary in the memo produced by the ip-legal infringement-triage skill (Anthropic's claude-for-legal repository) is a table giving each factor a flag and a direction: senior, accused or mixed. After it comes the statement "This skill does not conclude" and a note that attorney judgment is required before acting. The template warns that acting on a triage without attorney review is how companies end up facing fee awards, Rule 11 sanctions, declaratory-judgment actions and enhanced damages.

```markdown
| Factor | Flag | Direction (senior / accused / mixed) |
|---|---|---|
| [factor 1] | [note] | [direction] |
```